**Q: Why does Anthropic care about health data before granting Enterprise Frontier Safeguards? I figured clicking through the terms was the whole gate.**

The terms are one of two conditions. Access to Enterprise Frontier Safeguards (EFS, in beta) on Claude Models on Google Cloud (Anthropic managed) also requires Anthropic to hold a record that your organization doesn't process protected health information (PHI). EFS isn't a HIPAA-eligible service, and that record rules out HIPAA readiness for the organization.

One group must not give that confirmation for its current organization, whether in the Verification Portal or through its account team: a company that has both a Business Associate Agreement (BAA) with Anthropic and Legacy Zero Data Retention (ZDR). Such a company uses EFS in a new organization.